Creating a design or slide deck and saving files to it both trigger a prompt in a Code session in **Manual** mode, scheduled Code runs included, in Claude Desktop on third-party (3P) from version 20.3155.0. Small edits go through unprompted once Claude has saved that item during the session, whereas certain changes, like image or font uploads, still need approval. On the create and save prompts the user can pick an option that, for saves, extends to files in the session's folders: **Always allow**.